**`--exclude-dynamic-system-prompt-sections` (Claude Code CLI)**

`--exclude-dynamic-system-prompt-sections` moves per-user context, such as the auto memory location, out of the system prompt and into the first user message. This improves prompt-cache reuse across different users and machines running the same task. Use it with `-p` for scripted, multi-user workloads.

```bash
claude -p --exclude-dynamic-system-prompt-sections "query"
```

The flag applies only with the default system prompt. It is ignored when `--system-prompt` or `--system-prompt-file` is set.